# Self-test: does Claude Code treat this target as critical?

Claude Code checks `rm` and `rmdir` targets against its critical paths, the directories that it protects from removal. Decide each case, then read the answers. In the first two, `<dir>` is an additional working directory of the session.

1. `rm -rf <dir>/*`
2. `rm -rf <dir>`
3. `cd logs && rm -rf a/*`
4. `rm -rf "$(pwd)"`
5. An `rm` aimed at `\\localhost\C$` on Windows

**Answers**

1. Yes. Additional working directories and their parents are critical when the removal is a glob under one of them.
2. Not under this check. Removing the additional directory itself doesn't trigger it.
3. Yes. It is one of some targets ending in `/*` or `/*/` whose reach Claude Code can't determine before running, like `rm -rf logs/*/*` and `rm -rf logs/*/`.
4. Yes. The `rm` is recursive and the target is nothing but command substitution output, which can't be checked ahead of time. Launching Claude Code from an environment with `CLAUDE_CODE_DISABLE_SUBSTITUTION_RM_PROMPT=1` disables this specific check.
5. Yes, on Claude Code v2.1.292 or later. Windows drive roots such as `C:\` and their top-level directories such as `C:\Windows` are critical, and that version counts `\\localhost\C$` and `\\?\C:\` as `C:\`. The same version requirement applies to the home directory's 8.3 short name (`C:\Users\LONGNA~1`) and to volume GUID paths such as `\\?\Volume{GUID}\work\build`, which don't reveal their drive.